`ListAutoPaging` and `Download` sit in different namespaces of the Anthropic Go SDK, and fetching the files of a Claude Managed Agents (beta) session needs both. The first belongs to `client.Beta.Files` and enumerates the files scoped to the session. The second belongs to `client.Files` and retrieves one file by its ID. `Download` fails with a 400 for a file whose `Downloadable` field is false, so the loop passes over those entries.

```go
// files comes from client.Beta.Files.ListAutoPaging
for files.Next() {
    f := files.Current()
    if !f.Downloadable {
        continue
    }
    resp, err := client.Files.Download(ctx, f.ID, anthropic.FileDownloadParams{})
    if err != nil {
        panic(err)
    }
    // read resp.Body here
    resp.Body.Close()
}
```